**I want to outdo Anthropic's orchestration mode example on effort. Is there an unlisted value I can request through a beta?**

No. The documented effort values for the Claude API are the full set, and there is no hidden level above them. Anthropic's Python example of an orchestration mode (a session-level switch that makes fan-out to parallel subagents the default) uses one of those documented values:

```python
MODEL = "claude-opus-5-6"
EFFORT = "xhigh"
```

The example sets that effort at the top level of each request, and doing so needs no beta header. Effort is only one of the mode's three pieces. The other two are a mid-conversation system message announcing the mode and a tool description that grants standing consent to run workflows.